For an overview of what an agent has stored, print one line per entry: path, byte count and the first eight characters of the hash for files, and the path plus `/` for directory-like `"memory_prefix"` entries. The default metadata view already supplies size and hash, so `view="full"` can be left off. On a Claude Managed Agents memory store (public beta), the Python SDK code is:

```python
for m in client.beta.memory_stores.memories.list(store.id, path_prefix="/"):
    if m.type == "memory":
        print(f"{m.path}  ({m.content_size_bytes} bytes, sha={m.content_sha256[:8]})")
    else:  # "memory_prefix"
        print(f"{m.path}/")
```

The loop rests on `memories.list` and a branch on `m.type`.